**Improving a Zeeg AI phone agent from Claude**

*Question: I'm nervous about this one. If I ask Claude to look at my Zeeg phone agent, won't it just rewrite the agent's prompt however it sees fit?*

The skill isn't written that way. The Zeeg plugin for Claude has a skill called `agent-tuning`, and its instructions tell Claude to apply only the improvements that you approve. First, Claude is to review the Zeeg AI phone agent's calls through the Zeeg MCP tools. From that review, it is to suggest concrete improvements to the agent's prompt, its greetings and its routing. The changes that you approve are the ones the skill has Claude apply, so the decision on each suggestion rests with you.